Priya maintains a logistics company's backend repository. Her team already has Claude model access in its AWS account, and she wants Claude to answer pull request comments through that account. Her first plan was to paste a permanent AWS access key into GitHub.

The Claude Code GitHub Action can run through Amazon Bedrock with no long-lived cloud credential. AWS is configured to trust the OpenID Connect (OIDC) token that GitHub issues to the workflow, and an IAM role trusted by that OIDC provider supplies short-lived credentials for each run. Priya adds one AWS secret to the repository where the action runs. It is named `AWS_ROLE_TO_ASSUME`, and its value is that role's ARN. The workflow's credentials step reads it:

```yaml
- name: Configure AWS Credentials (OIDC)
  uses: aws-actions/configure-aws-credentials@v4
  with:
    role-to-assume: ${{ secrets.AWS_ROLE_TO_ASSUME }}
    aws-region: us-west-2
```

She replaces `us-west-2` with her own region.